`anthropic_beta_tunnel_certificate` is a data source in the Anthropic Terraform provider, which is installed from the Terraform Registry as `anthropics/anthropic` and is in public beta. It represents a CA (certificate authority) certificate attached to a tunnel. The certificate comes with one requirement for your side of the connection: the server certificate of the gateway in your network must chain to it. Because the provider is beta pre-release software, Anthropic notes that breaking changes may require updates to your configuration.